**From intent to call: scheduled deployments in the Python and TypeScript SDKs for Claude Managed Agents**

Recurring agent work in Managed Agents (beta) is modeled as a scheduled deployment: a `depl_` resource with a cron schedule, which creates a session whenever it fires. Python and TypeScript share the method names under `client.beta.deployments`, and the SDK sets `anthropic-beta: managed-agents-2026-04-01` on these calls.

| You want to | SDK method | HTTP request |
| --- | --- | --- |
| Put an agent on a timetable | `create` | `POST /v1/deployments` |
| Change the configuration | `update` | `POST /v1/deployments/{deployment_id}` |
| Hold scheduled triggers | `pause` | `POST /v1/deployments/{deployment_id}/pause` |
| Resume the schedule | `unpause` | `POST /v1/deployments/{deployment_id}/unpause` |
| End it for good | `archive` | `POST /v1/deployments/{deployment_id}/archive` |
| Trigger it now | `run` | `POST /v1/deployments/{deployment_id}/run` |

All six rows are `POST` requests, including the update.

The `pause` and `run` rows interact in a way that is easy to miss. A pause covers scheduled triggers only, so `run` still fires a paused deployment. That is useful for trying an updated configuration before resuming. It also means that pausing does not stop a script or a button that triggers manual runs.

To learn how an attempt went, a webhook handler can follow a `deployment_run.*` event. The field `data.deployment_run_id` identifies the run record, which is fetched with `GET /v1/deployment_runs/{deployment_run_id}` (GetDeploymentRun). The matching method is `client.beta.deployment_runs.retrieve` in Python and `client.beta.deploymentRuns.retrieve` in TypeScript.